**Worked example: following a replacement bucket through verification**

An organization uses customer-owned storage for Claude on Google Cloud's Agent Platform, meaning that its own Cloud Storage bucket is set for a region of project `123456789012`. It has just replaced `old-bucket` with `new-bucket` in region `us`. To watch the change, it calls the Claude API's Get Google-Managed Project Data Controls endpoint, which is in beta and requires the `anthropic-beta` value `google-managed-data-controls-2026-09-01`.

The first read shows this entry for `us` in the `status` map of `storage`:

```json
{
  "type": "pending",
  "effective_bucket": {
    "bucket_name": "old-bucket",
    "project_number": "123456789012"
  },
  "failed_checks": []
}
```

The type `pending` says that the region is verifying the configured bucket. `effective_bucket`, a field that every storage region status includes, names the bucket that the region applies now. It still points to `old-bucket`, because the previous bucket is reported for as long as a replacement is `pending` or `failed`. For a region that applies no bucket, the value would be `null`.

The empty `failed_checks` array means that no check has failed. Had the latest reported attempt failed any, each would appear as an entry with `check` (which check failed), `message` (what failed and, where you can fix it, what to change) and `role`.

A later read returns `"type": "active"`. Now `new-bucket` has passed verification, the region applies it, and `effective_bucket` names it. The status also gains a `validated_at` field.

From this point `failed_checks` reports on the latest reported daily verification. It is empty when that verification passed, and it can hold entries on a region whose type is `active`.